During a cleanup at a solar-panel installer, someone removes the Google service account behind an old quote-drafting tool. Months later, a colleague might create another account for unrelated work and give it the identical address. The tool's developer asks whether that newcomer would inherit Claude API access.

An address alone cannot tell the two accounts apart, since a Google service account can be deleted and a new one created with the same email. Workload Identity Federation (WIF) handles this in the federation rule, which matches the claims in a Google identity token before exchanging it for a Claude API access token. The developer pins `sub` next to `email`:

```json
"claims": {
  "sub": "104892101234567890123",
  "email": "inference-worker@my-project.iam.gserviceaccount.com"
}
```

`sub` is the account's numeric unique ID, and Google never reuses it. A recreated account would carry the old email but a different `sub`, so it would not satisfy the rule.